Sofia, a Claude Tag admin at a game studio, wants to prepare Claude's access for a private Slack channel where a small team is planning an unannounced title. She types the channel's name into the search field on the **Channels** tab at `claude.ai/admin-settings/claude-tag`, and it doesn't show up under **Channels Claude isn't in**.

That list holds only public channels that don't have a page yet. A private channel follows a different order: someone adds Claude to the channel in Slack first, and the channel's page then appears on the **Channels** tab.

So Sofia asks the team to add Claude in Slack. When the page appears under its workspace, she opens it and selects **Add > Bundle** under **Claude's access** to attach a bundle, which gives Claude access in that channel beyond the workspace baseline.